**Could a delegated admin promote themselves?**

Rohan, a security lead at a fintech startup, is reviewing a plan to hand billing duties in Claude to the finance manager. He asks whether she could use that access to grant herself other admin powers.

In Claude Enterprise, specific admin permissions are delegated through custom roles. A member in a custom role can give themselves more access only if the role includes Identity & Access set to Manage. That permission covers editing roles and groups, and it can be used to change role definitions, including the holder's own role. As long as the finance manager's roles leave it out, she can't expand her own access. Identity & Access at Manage should be reserved for trusted security and IT administrators, so Rohan keeps it out of the finance role and limits it to those people.